**I've sent clients public links to some Claude chats and published a few artifacts I made in chats. Can I turn those links back on after joining our Team org?**

No. When a personal Claude account migrates to a Team or Enterprise organization, public share links to chats stop working permanently. So do the public links of published legacy artifacts, the kind made in a chat. You can't republish those from the organization either, because publishing a legacy artifact isn't available on Team and Enterprise plans. Pending share invites don't move as well. Before migrating, save a copy of anything you've published as an artifact, and get the publicly linked content to your clients another way.